**Can I influence how a workflow run is organized in Claude Managed Agents, or only whether one happens?**

Prompt instructions can shape the run itself. A workflow run is the background execution of a multi-agent program that your agent writes; it is part of the Managed Agents beta and requires the `multiagent_20261001` type, unavailable on Amazon Bedrock. For a contract reviewer, you might cover three areas:

- **Splitting the work:** ask for one agent per contract, then a second agent that reviews every contract for what the first missed. Whatever fails review is redone and reviewed again.
- **Agent failures:** say that a single failing agent must not fail the run, that an unread contract is listed as not covered, and that you want those contracts reported at the end.
- **Duration:** write "Give the run a one-hour time limit."